A clinical reviewer receives a thick packet of notes for an imaging request, much of it unrelated history, and wonders what the automated review will pull out of it. The Intake & Assessment subskill of Anthropic's Prior Authorization Review skill calls its approach policy-aware extraction: "Focus clinical extraction on what policy criteria need." The subskill searches for the applicable coverage policy, such as an LCD or NCD found through the CMS Coverage MCP connector, then extracts clinical data and maps it to that policy's criteria. The criteria therefore determine which facts Claude concentrates on. Extracted data is written to `waypoints/assessment.json` under `clinical`, in fields including `chief_complaint`, `key_findings`, `prior_treatments` and `extraction_confidence`.